An architecture studio's principal has just hired an office assistant. She asks whether the assistant could use an AI tool to reach emails and contracts that are otherwise closed to him.

In Claude for small business, Anthropic's workflow offering for owners, he could not. Claude respects the permissions already set in each tool. If an employee can't see something in Gmail or Docusign today, they can't see it through Claude.

Claude's own view is limited in two ways. It sees only what the connected account is allowed to see, and only when a workflow that has been turned on needs it. The principal also sees which tool Claude is touching before anything runs, and she chooses how often Claude asks for approval. If she wants to end access to a tool, she can disconnect it at any time in Settings.